Formula injection defense in the tabular-review skill (corporate-legal plugin, Anthropic's claude-for-legal repository) applies before any Excel, Sheets or CSV cell is written. The skill treats counterparty-sourced text as attacker-controlled, including contract quotes, party names, registered agent data and CLM (contract lifecycle management) exports. The fix is a single-quote prefix, so that the cell below displays `=SUM(A1:A10)` as text instead of executing it:

```
'=SUM(A1:A10)
```

Every cell with text from a document, a tool result or a user paste is covered. Column headers Claude controls and values it computes are safe.